**Q: I added a skill to our plugin, and the new version upload now returns `409 skill_name_taken`. No other skill in the plugin uses that name. What's it colliding with?**

The collision is outside the plugin. In the Claude Enterprise Plugins API, `POST /v1/organizations/plugins/{plugin_id}/versions` returns `409 skill_name_taken` when the plugin is in the library marketplace and the uploaded version adds a skill with the same name as an organization skill.

There are two fixes. You can rename the skill in your plugin's files and upload again, or you can remove the organization skill in claude.ai. This differs from a `409` that carries no `error_code`, which signals an upload or served-version change still in progress and only calls for a retry shortly afterward.